A security analyst at a mapping startup can list every code library in the company's product. When a colleague asks where the fine-tuned model came from and what data trained it, she finds she has no comparable inventory.

What she lacks is an AI Bill of Material, or AI-BOM. As Anthropic's "Zero Trust for AI Agents" guide explains it, the concept extends software composition analysis to AI components. An AI-BOM tracks model provenance, training dataset lineage and fine-tuning parameters. OWASP's AI-BOM extends its CycloneDX ML-BOM and is available as a web tool.

The guide recommends integrating the AI-BOM into existing supply chain security processes. The analyst would record the model's origin, datasets and tuning parameters there and treat model components with the same rigor she already applies to code dependencies.